**Testing your own session store in TypeScript**

Suppose you wrote `MyStore`, a `SessionStore` that keeps Claude Agent SDK transcripts in your own backend. Testing it takes your runner's `test` function and an async factory that yields a new, isolated store each time it is invoked; a unique bucket prefix, key prefix or table name achieves the isolation. Both go to `runSessionStoreConformance` from the vendored `./conformance.ts`:

```typescript
import { describe, test } from 'vitest'
import { runSessionStoreConformance } from './conformance.ts'

describe('MyStore', () => {
  runSessionStoreConformance(async () => new MyStore(/* fresh isolated state */), {
    test,
  })
})
```

If `MyStore` implements `listSessionSummaries`, also import `foldSessionSummary` from `@anthropic-ai/claude-agent-sdk` and pass it next to `test`.